**Allowed Claude branding for Agent SDK partners**

Claude branding is optional for partners who integrate the Claude Agent SDK. Those who do reference Claude in their product have three allowed forms. "Claude Agent" is preferred for dropdown menus. "Claude" alone is allowed within a menu that is already labeled "Agents." "{YourAgentName} Powered by Claude" is allowed if you have an existing agent name.